**Resend in the Claude Marketplace**

Resend is an email service that appears as a connector in the Claude marketplace. Its listing opens with the line "Email for developers." and presents the service as a way to deliver transactional and marketing emails at scale. Resend also pitches itself as "The best way to reach humans instead of spam folders." That description is the company's own.

The connector takes the form of an MCP server, the single integration through which an AI agent works with Resend. According to the listing, this server gives the agent native access to the full Resend platform, so a user can manage all aspects of their email infrastructure by writing in natural language.

Mail moves through the connector in two directions. On the outbound side, the agent has six operations available for emails: send, list, get, cancel, update and batch send. A message can be written as HTML or as plain text. Attachments can come from a local file, from a URL or as base64 data. The connector also supports CC and BCC recipients, reply-to, scheduling, tags and topic-based sending.

The inbound side is narrower. For received emails, the connector can list the messages and read them, and it can list the attachments on received mail and download them.

A user could therefore ask the agent to read an incoming message and download the attached file, then ask it to schedule an HTML email with a colleague on CC. Both requests go through the same Resend integration.